`current_mode` and `previous_mode` are fields of the Claude Compliance API activity `org_claude_code_managed_settings_mode_updated`, which records a switch of an organization's Claude Code managed-settings serving mode between a single organization-wide document and group-based profiles. `current_mode` is the serving mode immediately after the change, and `previous_mode` is the one immediately before it. Each field takes one of three values: `"group_based"`, `"org_level"` or `"unspecified"`.